**When did self-hosted sandboxes show up for Managed Agents? Is it still some invite-only thing?**

Anthropic announced self-hosted sandboxes for tool execution in Claude Managed Agents on May 19, 2026. The release was a public beta, and the account type listed for it is API. A self-hosted sandbox is an environment that you control and configure, in which a managed agent runs its tools in place of running them on Anthropic's infrastructure. At the announcement the feature carried the Beta label.